A Go program that customizes the URL-fetching tool of a Claude Managed Agents agent works in two layers. The inner layer is the tool's own params struct, passed by pointer. The outer layer wraps it in the matching arm, chosen from `OfWebFetch`, `OfWebSearch`, `OfBash`, `OfRead`, `OfWrite`, `OfEdit`, `OfGlob` and `OfGrep`. The wrapped value is the entry that goes into `configs` on `agent_toolset_20260401`, and the wrapper type is `BetaManagedAgentsAgentToolConfigParamsUnion` (fields elided below).

```go
BetaManagedAgentsAgentToolConfigParamsUnion{OfWebFetch: &anthropic.BetaManagedAgentsWebFetchToolConfigParams{...}}
```